A market research firm has 250,000 open-ended survey answers that Claude should sort into themes. The developer plans to submit all of them for background processing in one go and wonders how much a single submission can carry.

With the Message Batches API, which processes Messages API requests asynchronously, one batch holds up to 100,000 requests or 256 MB. At one request per answer, 250,000 answers need at least three batches, for example two of 100,000 and one of 50,000.

Size matters as well as count. If each request carries a long prompt, the batch can reach 256 MB well before it reaches 100,000 requests. The firm's Java code should therefore track both figures while it calls `.addRequest(...)` on the `BatchCreateParams` builder, and submit through `client.messages().batches().create(...)` before either limit is passed.